Wei, a platform engineer, attached one credential for an internal API at the workspace level and later a second credential for the same host on a single Slack channel. Now he wonders which one Claude uses in that channel, and whether the workspace one serves as a backup.

Claude Tag, which is Claude working in a team's Slack channels, follows a fixed rule. Of the scopes involved (the Slack root, the workspace, the channel), the narrowest one supplies the credential for a host. In Wei's channel that is the channel's credential, and Claude Tag never falls back to the broader workspace credential.

Within any one scope, Wei should bind a single credential for each host. The Claude's access table on the scope's admin page then maps hosts to credentials one-to-one, which keeps it readable for him and for any security review.